After approving his garage's colors during setup, Marcus wonders whether he will be asked about them again each time he requests a different report, say a cash snapshot one day and a reorder list the next. He won't be. In Anthropic's Small Business plugin, the onboarding skill `smb-onboard` stores the brand values it resolves in the `## Business context` block, the stored profile of the business.

The values go into that block's Brand colors and Logo fields. A Brand font line is added only when a usable font-family was found on the business's website. The plugin's artifact style guide gives the reason: every skill's artifact, meaning the HTML page a skill produces, reads the same tokens (the color and font values) without re-deriving them. Marcus's cash snapshot and reorder list therefore draw on one saved set of values.